**Our agent on Claude Opus 5 forces a tool on the first turn and relaxes to `auto` after that. What does the switch do to prompt caching?**

It invalidates the cached messages. With prompt caching in the Claude Messages API, a request whose `tool_choice` differs from the previous one loses the cached message content. Going from this:

```json
{"type": "tool", "name": "get_weather"}
```

to this:

```json
{"type": "auto"}
```

counts as such a change. The other cached parts survive: your tool definitions and your system prompt remain cached across the switch. So the effect falls on the conversation messages only. To avoid this particular invalidation, send the same `tool_choice` value on consecutive requests. Every later flip between options invalidates the cached messages again.